A support engineer named Gwen gets a complaint from a customer whose application cannot sign in to her company's MCP server. The server supports only the newer method, CIMD (Client ID Metadata Document), and the customer's host hasn't adopted it yet.

The fallback is Dynamic Client Registration (DCR), described in the auth reference of the `build-mcp-server` skill in Anthropic's mcp-server-dev plugin. With DCR, the MCP host discovers the server's `registration_endpoint`, POSTs its metadata to register itself as a client, gets back a `client_id` and then runs the auth-code flow.

Gwen's team keeps the same server responsibilities as for CIMD, with one change: instead of fetching the `client_id` as a URL, the server runs a registration endpoint that stores client records. MCP spec 2025-11-25 demoted DCR to MAY, so it is a backward-compatibility fallback, to be implemented when hosts that haven't moved to CIMD need support.